Account managers at a printing company want a morning digest that says which label changed on the team's claude.ai chats, in readable words such as `cost_code`. The developer's draft shows only opaque identifiers.

The digest draws on `claude_chat_tags_updated`, the activity in the Compliance API's Activity Feed that records chat tag changes in eligible Claude Enterprise organizations. It identifies each changed tag key by an ID prefixed `tkey_` and never includes the key's text or a value.

To obtain the text, the developer gets the tag key by its ID, authenticating with an Enterprise Admin API key that has the `read:project_tags` scope. That makes two credentials if the digest also shows current values: those come from `tags` on the chat endpoints, which need a Compliance Access Key with `read:compliance_user_data` and return 403 Forbidden to Admin API keys.